**Why is `created_at` older than the day I gave this group its settings?**

*I assigned Claude Code managed settings to one of our groups recently, but the API shows a `created_at` from well before that. Isn't that field the assignment date?*

No, it describes the settings document, not the assignment. In the `BetaClaudeCodeRBACGroupManagedSettings` object returned by the Claude API's Get RBAC Group Claude Code Managed Settings endpoint, `created_at` is the moment the settings document that the RBAC Group uses was first stored, written in RFC 3339 format. That moment can come before the group received its settings, so an earlier date is expected behavior. The value is also not fixed: if the group gets a different document, `created_at` changes. The endpoint is part of the Claude Code Managed Settings API, in beta for Claude Enterprise organizations only.